# How to stop users from downloading a build-only submodule with your Claude Code marketplace

Suppose the repository of your Claude Code plugin marketplace has two git submodules: a small tool that your plugin runs and a large one that only your build uses. With Claude Code v2.1.295 or later, adding a marketplace clones the repository and fetches just the submodules holding plugin files, and you decide which ones qualify by where you place each plugin.

1. **Check where the plugin sits.** If it is at the marketplace root, the directory containing `.claude-plugin/`, then a single reference from one of its files to a path inside any submodule makes Claude Code fetch all of the repository's submodules, including the large one.

2. **Move the plugin into a subdirectory**, such as `plugins/my-first-plugin`. For a plugin in a subdirectory, Claude Code limits itself to submodules inside the plugin's directory and a submodule that contains it.

3. **Sort the submodules.** Place the tool that the plugin needs inside the plugin's directory, and leave the build submodule outside it.

4. **Update the entry** in `.claude-plugin/marketplace.json`, writing the relative path from the marketplace root with no `..`:

   ```json
   { "name": "my-first-plugin", "source": "./plugins/my-first-plugin" }
   ```

5. **Validate, then install.** A path to a directory that doesn't exist gets through `claude plugin validate`, so only `claude plugin install` reveals it, with `Source path does not exist: <path>`.